**Availability of async tools**

Async tools, the Anthropic feature that lets an app mark a tool as still running so Claude can keep working until the result arrives, have a different release status on each of two products. They are generally available on the Messages API and in public beta on Claude Managed Agents. In both places they work with Claude Opus 4.8 and newer models. Batch requests can't use async tools, and some organizations and platforms don't have access to them.